A user who finishes onboarding an entity into TRES Finance is meant to receive a recap of seven items: how many wallets were uploaded across how many networks, the collection of on-chain data, validated balances with outstanding issues noted, the status of reconciled gaps, the configured cost basis strategy, the number of contacts exported and imported, and the number of rollup rules created. Claude gives it after every step has been completed or skipped, as instructed by `tres-onboarding` in the TRES Finance plugin for Claude Code.